**The removal-only request in the Claude Tag API**

A removal-only request is a call to Update Bundle Repositories whose list drops entries from a Bundle and adds none. Suppose the write access list holds `acme/api` and `acme/legacy`, and an administrator sends:

```json
{"repositories": ["acme/api"]}
```

`acme/legacy` leaves this Bundle's write access list. Three things lie outside what the request settles. The Claude Tag API is in beta and serves Claude Enterprise organizations only.

**Work in progress.** Sessions that are already running pick up the change, but there is a delay. Content that a session copied from `acme/legacy` earlier stays with that session.

**Grants from elsewhere.** Write permission is decided across all of a session's Bundles, and a single write grant is enough. If a second Bundle grants write access to `acme/legacy`, the session can still write, even when a third lists the repository as read-only. The second Bundle may be one that Claude Tag manages, such as a Slack channel's own Bundle.

**Stored names.** For each repository, a Bundle keeps the name that it had at the last change to its list. The API consults this stored name when it decides whether to accept a former name, meaning one that has since changed on GitHub. A removal-only request fails to refresh stored names in two situations:

- The organization stores data outside the US.
- The organization uses, might use, or couldn't be checked for a customer-managed encryption key (CMEK).

A request that changes nothing also leaves stored names alone, in every organization. Resending an identical list is therefore no way to bring them up to date after a rename.